**`CLAUDE_CODE_USE_BEDROCK` with a 1-hour cache (Python)**

`CLAUDE_CODE_USE_BEDROCK` and `ENABLE_PROMPT_CACHING_1H`, set together in `ClaudeAgentOptions.env`, run a Claude Agent SDK agent on Amazon Bedrock and request a 1-hour prompt cache TTL in place of the 5-minute default. The Bedrock variable needs working AWS credentials, and the query fails without them. One-hour cache writes are billed at a higher rate than 5-minute writes.

```python
from claude_agent_sdk import ClaudeAgentOptions, query
import asyncio


async def main():
    options = ClaudeAgentOptions(
        env={
            "CLAUDE_CODE_USE_BEDROCK": "1",
            "ENABLE_PROMPT_CACHING_1H": "1",
        },
    )

    async for message in query(prompt="Summarize this project", options=options):
        print(message)


asyncio.run(main())
```